The suggested Claude Cowork prompt for a clickable prototype is run with Cowork pointed at a folder containing the flow description and design system files:

```
Build a clickable HTML prototype of the flow in this folder using only components from our design system library. Wire up the navigation, use realistic placeholder data, and write it to prototype/index.html so I can click through in a browser.
```

It restricts the build to the team's own library, asks for working navigation and believable data, and names `prototype/index.html` as the output file. It works without the Design plugin.